A telescope-session planner for amateur astronomers runs on Claude Sonnet 4.6, where each request fixes how many tokens the model may spend on reasoning. The developer wants to upgrade to Claude Sonnet 5.6 by changing the model ID alone.

The request needs a second edit. Setting `thinking.type` to "enabled" together with `budget_tokens` is manual extended thinking. This mode is deprecated on Claude Opus 4.6 and Claude Sonnet 4.6, and later models, Claude Sonnet 5.6 included, do not accept it.

The latest Claude models use adaptive thinking instead: the model decides how much to think, and the effort parameter steers that decision. Adaptive thinking is always on for Claude Fable 5.2, Claude Opus 5.6 and Claude Sonnet 5.6. To migrate, the developer removes the "enabled" setting and `budget_tokens`, switches to `claude-sonnet-5-6`, and sets effort explicitly if the `medium` default does not suit the planner.